**Q: Am I remembering correctly that Aura Intelligence took a job that ran for months and got it down to about half an hour using Claude?**

Yes. According to Anthropic's case study on Aura Intelligence, title classification used to take the company 2-3 months, and with Claude in Amazon Bedrock it became a 30-minute automated process. Title classification is the work of sorting job titles into role categories across different industries and languages, which Aura needs for its workforce analytics platform. Before it had AI capabilities, Aura categorized roles with basic manual lookups and fuzzy matching.